An administrator at an architecture firm, Diego, knowingly left one Claude setting short of the recommendation, and the risk was accepted on record. Months later he wants to list such cases without digging through old email.

The Compliance API's security posture endpoint, `GET /v1/compliance/organizations/{organization_id}/security_posture`, marks them. A control whose `status` is `failed_check_accepted_risk` is one where the automatic check fails and an accepted risk is in effect. An automatic check reads a value from the organization, usually one of its settings.

Searching by `rating` would not single these out, since the `passed` rating includes a control with an accepted risk in effect, whether automatic or manual. Diego also shouldn't confuse this status with `attested_accepted_risk`, which is for manual controls. This Python snippet picks them from the parsed response:

```python
for c in posture["controls"]:
    if c["status"] == "failed_check_accepted_risk":
        print(c["display_name"], c["current_value"], c["desired_state"])
```